Beekeepers using a hive-tracking app ask Claude to crunch a year of honey weights and write a summary file. The developer currently has Claude paste the whole result into its reply and copies it out with string matching, which breaks often.

When Claude writes a file with the code execution tool or a skill, the Files API on the Claude API lets the app fetch that file directly. Its `file_id` appears in the `bash_code_execution_tool_result` content block of the Messages response that created it. With the Anthropic Python SDK, two lines save it to disk:

```python
file_content = client.files.download(file_id)

file_content.write_to_file("downloaded_file.txt")
```

This works only for generated files, whose metadata shows `"downloadable": true`. Passing the ID of the weight log that the app itself uploaded returns a 400 error.